A bootcamp graduate wants to keep an app's server code, browser code, cloud setup and tests in one repository and is unsure what to create first. The Canopy build plan in Anthropic's archived riv2025-long-horizon-coding-agent-demo repository shows one approach. It requires the `generated-app/` directory to be a monorepo, a single repository of several packages, using npm workspaces. Phase 0 has four steps. It creates a root `package.json` that declares the workspaces:

```json
{ "workspaces": ["shared", "backend", "frontend", "infrastructure", "e2e"] }
```

It adds `tsconfig.base.json` with strict settings and scaffolds every workspace directory with its own `package.json`. Finally, it verifies that `npm install` resolves the workspace references. That check matters because both `frontend/` and `backend/` depend on the `shared/` package.